A freelancer building a remote music-lesson app has already pulled the Y, U and V values for a pixel out of a video frame. What he lacks is the arithmetic that turns them into red, green and blue using whole numbers.

The Zoom plugin's Video SDK Windows guide, published in Anthropic's knowledge-work-plugins repository, gives a BT.601 integer conversion. It subtracts 16 from Y and 128 from both U and V, weights the results, adds 128, and shifts right by 8 bits:

```cpp
// BT.601 conversion
int C = Y - 16, D = U - 128, E = V - 128;
int R = (298*C + 409*E + 128) >> 8;
int G = (298*C - 100*D - 208*E + 128) >> 8;
int B = (298*C + 516*D + 128) >> 8;
```

Red depends on C and E, blue on C and D, and green on all three. The guide's sample then clamps each result to 0–255 before writing it to the bitmap.